**The last published version of a Claude directory plugin**

The last published version of a plugin is what the Claude directory continues to serve until a newer version is published. Every update goes through the directory's validation and security scan, and a new version can fail those checks or be held for a reviewer. Neither outcome takes the listing down. The earlier published version simply stays in place while the new one remains unpublished.